Assigning a selected role to a member who is set to **User**, **Owner** or **Primary owner** doesn't bring that member under AI security server inspection in Claude Enterprise Inference hooks. Inspection reaches only members set to **Custom roles** who hold a selected role, so it reaches nobody when there are none. Custom roles with **All capabilities** or **All generally available** as their **Capability access** need selecting like any other role. These rules hold while the **Inspect** setting is **Only selected roles**.